Claude Platform on AWS is supported by the Anthropic CLI (`ant`) from version 1.42.0, with a newer release required for `ant apply`. Configure it with a region and a workspace ID, as variables or as flags:

```sh
export AWS_REGION="<region>"
export ANTHROPIC_AWS_WORKSPACE_ID="<workspace id>"
```

The flag equivalents are `--aws-region` and `--aws-workspace-id`. AWS is selected by the workspace ID, by `--aws-region` or by an AWS API key, and never by `AWS_REGION` alone. `ant beta:worker` doesn't read any of these settings.